**Q: New to containers here. My MCP tunnel proxy for Claude Platform quits immediately with `open /data/tls.key: permission denied`, but the file is definitely there. What am I missing?**

The file exists, but the proxy isn't allowed to read it. In the MCP tunnel stack on Claude Platform (research preview), the proxy container runs as a non-root user. When the TLS key has mode `0600`, that process is denied access, and the proxy exits with the message you quoted.

Change the mode on the key file:

```bash
chmod 644 data/tls.key
```

Note the two paths: the log shows `/data/tls.key`, while the command uses `data/tls.key`. Start the proxy again once the mode is `644`.